**Proving Claude can fetch real Google content**

To confirm that Claude can retrieve data and not just list a service, request a concrete item: today's events from Google Calendar, say, or a document in Google Drive by its name. Make the request in the thread where you first asked `@Claude what can you access from this channel?`, inside a channel that has the connector on. A read of real content is the confirmation that the Claude Tag Google connector for Drive, Calendar, or Gmail is working.